The operations lead at a support call center wants a nightly script that pulls the log of phone calls handled in Zoom Contact Center. He asks which permission the app needs for that one job.

The classic-scopes reference in the partner-built Zoom plugin for Claude (GitHub repository anthropics/knowledge-work-plugins) points to `contact_center_voice_call:read:admin`. An OAuth scope is a named permission that an app requests, and this classic scope is described as "view voice call information". It has exactly one associated API, List voice call logs, which is the call his script makes.

A similar name sits just above it in the file: `contact_center_voice_call:master` is associated with the same API but is described as viewing a sub account's voice call information. For his script, he adds this scope to the app:

```
contact_center_voice_call:read:admin
```